**User Profiles in the Anthropic C# SDK, 12.59.0 to 13.1.0**

User Profiles became generally available in version 12.59.0 (2026-10-20) of the Anthropic C# SDK. Version 12.60.0, released on the same day, added organization webhook endpoints and user profile enforcement events. One day later, version 13.1.0 (2026-10-21) added enforcement status, enforcement actions and a filter to user profiles.